A warehouse-robotics company has a Rust service and a Go service that both manage folders of picking-report instructions for Claude. An engineer copied the call path from a Python snippet into each one, and neither compiles.

The folders are Agent Skills, and each SDK spells the Skills namespaces its own way. Where Python writes `client.skills` and `client.beta.skills`, the others use:

| SDK language | Non-beta | Beta |
| --- | --- | --- |
| C#, Go | `client.Skills` | `client.Beta.Skills` |
| Java, Rust | `client.skills()` | `client.beta().skills()` |
| PHP | `$client->skills` | `$client->beta->skills` |

So the Rust service calls `client.skills()` and the Go service uses `client.Skills`. The non-beta column is the target when migrating off the `skills-2025-10-02` beta header. The beta column needs care: Go SDK releases before 1.68.0 send that header from `client.Beta.Skills` even when no beta names are given.